When a developer working in Claude Code wants login, registration, account recovery or email verification added, Ory's plugin has a skill intended for that request. The result is a full authentication system built on Ory Network, and the user interface layer is Ory Elements. That skill is ory-auth-setup, one of six included in the Ory Agent Plugin from the Claude plugin marketplace.